Users whose HubSpot plan doesn't include Marketing Hub Professional can still schedule their social posts through Buffer, Later or another scheduler, by importing a file that Claude exports with these column headers:

```
Date,Time,Channel,Caption,ImageURL,Status
```

Claude hands it over with the message: "I've prepared a scheduling CSV since your HubSpot plan doesn't include social staging. You can import this into Buffer or Later. [file path]" This is the CSV fallback in the HubSpot staging reference of the canva-creator skill, in Anthropic's small-business plugin.